Tomás runs a greenhouse monitoring agent on the Claude TypeScript Agent SDK. He wants to know how long a repeating humidity check will keep going, and he suspects that single reminders are piling up unnoticed.

Two optional fields in the output of the `CronCreate` tool cover these concerns:

```typescript
maxAgeMs?: number;
otherOneShots?: Array<{ id: string; humanSchedule: string; prompt: string }>;
```

`maxAgeMs` is the age at which a recurring job ends. It requires Claude Code v2.1.330 or later, which means an SDK release with the same patch number or later, since the SDK version tracks the Claude Code version it bundles.

`otherOneShots` can appear when the new job is one-shot. It lists up to 10 other session-only one-shot jobs that haven't fired, each with `id`, `humanSchedule` and `prompt`. Tomás can compare the prompts to spot duplicates, keeping the cap of 10 in mind.